**Q: Why does a Claude image block have `type` twice? It looks redundant to me, honestly.**

The two fields answer different questions. The outer `"type": "image"` identifies the kind of content block. The inner one, `source.type`, tells the Claude API how the image is supplied, and it determines which fields accompany it. A value of `"base64"` means inline data and comes with `media_type` and `data`. A value of `"url"` means a hosted image and comes with `url`. As Python SDK dictionaries:

```python
# Inline: image_data is the base64-encoded string
{"type": "image",
 "source": {"type": "base64", "media_type": "image/png", "data": image_data}}

# Hosted
{"type": "image",
 "source": {"type": "url", "url": "https://example.com/image.png"}}
```

Either block goes in the `content` list of a user message passed to `client.messages.create`.